Whenever the admins of a city library system change the baseline availability for their collection of Claude extensions, a developer copies the new value by hand onto one cataloging extension that has its own rule. He would like to stop copying, provided the branch librarians keep their separate rule.

Deleting the plugin's organization-wide installation setting through the Plugins API (Claude Enterprise) does this:

```python
client = anthropic.Anthropic()

client.organization.plugins.installation_settings.remove(
    "organization",
    plugin_id="plugin_01Hq3vX8kZcN2mB7pR4tY9wL",
)
```

After this Python SDK call, the plugin reports `organization_installation_preference_inherited` as `true`. It takes the default installation setting of its marketplace, the collection it belongs to, and follows later changes to that default. Group settings are unaffected, so the librarians' rule stays. The call applies to organization-owned plugins and needs an Enterprise Admin API key with `write:plugins`.